**Q: I'm new to this. I asked the Claude usage report for a whole month with `limit=7` and only got part of it. How do I get the rest?**

Fetch the following pages. Both endpoints of the legacy Usage and Cost API for Claude Console organizations, `/v1/organizations/usage_report/messages` and `/v1/organizations/cost_report`, paginate large datasets.

Check `has_more` in the response. When it is `true`, send the same request again and pass the response's `next_page` value in a query parameter named `page`. Stop once `has_more` comes back `false`.

If the first response includes `"next_page": "page_xyz..."`, the second request is:

```bash
curl "https://api.anthropic.com/v1/organizations/usage_report/messages?\
starting_at=2025-01-01T00:00:00Z&\
ending_at=2025-01-31T00:00:00Z&\
limit=7&\
page=page_xyz..." \
  -H "anthropic-version: 2026-10-21" \
  -H "x-api-key: $ANTHROPIC_ADMIN_KEY"
```